**I assumed `client.beta.skills.versions.download(skill_id, version)` was the right order, since the skill comes first in the URL. Is it?**

No. In the Anthropic Python SDK, the beta methods `retrieve`, `delete` and `download` on `client.beta.skills.versions` all have the signature `(version, *, skill_id)`. The version goes first, and the `*` means `skill_id` has to be passed by keyword.

```python
client.beta.skills.versions.retrieve(version, skill_id=skill_id)
client.beta.skills.versions.delete(version, skill_id=skill_id)
client.beta.skills.versions.download(version, skill_id=skill_id)
```

`retrieve` sends GET /v1/skills/{skill_id}/versions/{version} and returns a `BetaSkillVersion`. `delete` sends DELETE to that same path and returns a `BetaDeletedSkillVersion`. `download` sends GET /v1/skills/{skill_id}/versions/{version}/content and returns a `BinaryAPIResponse`.